**We run Claude Desktop through Bedrock Mantle. I assumed Auto mode always has a local fallback if the provider doesn't review actions. Is that permanent?**

No, the fallback has an end date. Claude Desktop's sessions are run by Claude Code, and Claude Code includes a built-in safety check that reviews Claude's actions in Auto mode when your model provider doesn't. That built-in check ends on February 16, 2027, at 10 AM Pacific Time (18:00 UTC).

The cutoff applies to all organizations, so deployments of Claude Desktop on 3P with Amazon Bedrock Mantle are included. From then on, an Auto mode action that needs a review and doesn't get one from the provider either waits for a user's approval or doesn't run.